A session spawned per request, no memory and no standing work describe the earlier Claude in Slack. A team that needs more than that gets it from the replacement: routines and channel watching for standing work, memory for each channel along with workspace notes shared from public channels, and a single persistent session for every thread that the channel shares. Those capabilities belong to Claude Tag, the New version.